Two steps get a tool-returned URL to an agent that has to fetch it. Step one is a check by the developer: is this a URL that you expect? Step two is delivery: send the checked URL in a `user.message` event. The procedure exists because, with async tools in the Claude Managed Agents beta (`managed-agents-2026-04-01`), a custom tool's result might not be enough for web fetch to treat the URL as having appeared in the session.